**Am I right that adding the Day AI Connector lets Claude work with our actual customer records, not just general sales knowledge?**

Yes. Day AI is an AI-Native CRM, and its Connector gives Claude direct access to your richly-structured customer data in Day AI. The Day AI listing in the Claude marketplace says this access enables "intelligent automation and decision-making grounded in real customer context." According to the same listing, that data comes from emails, chats and meetings, which Day AI turns into structured CRM data. The Connector's tools include `keyword_search`, `read_object_history` and `create_or_update_opportunity`, among others.